# Authorization mix-up attacks in the Model Context Protocol

The Model Context Protocol (MCP) increasingly runs in settings where several authorization servers, identity providers (IdPs) and intermediaries operate side by side. That variety makes one OAuth attack realistic: the mix-up attack. An attacker tricks a client into attributing an authorization response to the wrong authorization server, and the result can be leaked tokens or escalated privileges.

OAuth specifications offer two defenses. The first requires an issuer parameter, `iss`, which names the authorization server that produced the response. The second has the client use a separate `redirect_uri` for every issuer it deals with. For MCP environments, the recommended choice is the first.

That recommendation comes from SEP-2468, "Recommend Issuer (iss) Parameter in MCP Auth Responses", a Standards Track proposal created on 2026-03-25. It follows RFC 9207 and places obligations of different strength on the two parties: including an explicit `iss` in MCP authorization responses is recommended, while validating it is required. Once a response is tied to the identity of one specific authorization server, an MCP client can recognize a response that came from an issuer it did not expect and refuse it. The benefit shows in deployments that involve more than one identity provider.

SEP-2468 has reached Final status. Its text is kept as a historical record of the design as it was accepted, so protocol changes made after finalization do not appear in it. An implementer who needs the authoritative requirements reads the current MCP specification and its changelog.